A client that reads one page of organization invites from the Claude API needs the invites themselves, the IDs at both ends of the page, and a signal about remaining results. The invites arrive in `data` as `OrganizationInvite` items. The boundary IDs are `first_id` and `last_id`, either of which may be null. Whether further results lie in the direction requested is reported by the boolean `has_more`. These four fields form the response of `GET /v1/organizations/invites`, the List Invites endpoint.